Usage limits on free Claude accounts reset every five hours. Two features that reach the internet count toward those limits: web search, which looks up current information, and web fetch, which retrieves the content of a page from a URL the user provides. Fetching a long article for a summary or analysis can take a significant portion of the limit, since the entire text enters Claude's context window.